The **Pause agents automatically** rule is what risk detection on a self-hosted Claude Managed Agents server uses to pause agents. Resuming a paused agent doesn't exempt it from the rule. If the agent still meets the rule after you resume it, the next risk detection check can pause it again.